A data engineer, Samir, exposes a video rendering job through a Model Context Protocol (MCP) server. The job runs for a long time, so he invented his own scheme: one tool starts the job, another checks on it, and he tracks job numbers by hand.

MCP Tasks addresses this pattern. It is an MCP extension, kept in the `modelcontextprotocol/ext-tasks` repository, that provides asynchronous task execution for long-running operations. It includes polling, mid-flight input and durable handles, which correspond to the pieces Samir assembled himself. MCP Tasks is at the Beta stage, with Core as its intended destination, meaning it aims for promotion into the core specification. In Beta, real usage is welcome, but changes are still allowed, breaking ones are documented, and the destination itself may change.